An answer stating that the grass is green and the sky is blue contains two claims, and each can have its own evidence. The Claude API can keep them apart: a claim travels with a list of pointers to specific locations in the documents that support it. For that reason, a response from the citations feature might be split into several text blocks, and code that renders or stores the answer has to handle more than one.